Thirty days is the default server-side retention period for enterprise deployments. That number comes up in a discussion of how long sensitive agent context should persist and how to roll back to known-good states after memory poisoning. The document that states it is Anthropic's guide "Zero Trust for AI Agents," under the heading on context retention policies in the phase titled "Safeguard agent memory."